# How to see your first Anthropic SDK span in Python or TypeScript

The Anthropic SDK can report its activity through OpenTelemetry. You get one span per request that the SDK sends and one per tool use that its tool runner executes, and your observability platform shows them nested in your own traces.

**1. Get the newest Anthropic SDK.** Setup starts with installing or upgrading to the latest version.

```bash
# Python
pip install --upgrade anthropic

# TypeScript
npm install @anthropic-ai/sdk@latest
```

**2. Add the OpenTelemetry SDK if your application lacks it.** Install it with a console exporter, which prints spans. Skip this if you already use the OpenTelemetry SDK. Python takes one package and TypeScript takes four.

```bash
# Python
pip install opentelemetry-sdk

# TypeScript
npm install @opentelemetry/api @opentelemetry/sdk-trace @opentelemetry/context-async-hooks @opentelemetry/core
```

**3. Register a tracer provider.** This is the OpenTelemetry object that creates spans and passes them to your exporter. Register it ahead of the first call that you want traced. The Anthropic SDK uses the provider that you register, so your SDK calls need no changes. In Python:

```python
from anthropic import Anthropic
from opentelemetry import trace
from opentelemetry.sdk.trace import TracerProvider
from opentelemetry.sdk.trace.export import ConsoleSpanExporter, SimpleSpanProcessor

provider = TracerProvider()
provider.add_span_processor(SimpleSpanProcessor(ConsoleSpanExporter()))
trace.set_tracer_provider(provider)

client = Anthropic()

message = client.messages.create(
    model="claude-opus-5-6",
    max_tokens=1024,
    messages=[{"role": "user", "content": "Hello, Claude"}],
)
print(message.content)
```

After the call to `claude-opus-5-6`, the console displays one `anthropic.messages.create` span.